**Working out which kept change did how much**

A faster Claude API configuration often bundles several changes, and the reader wants to know what each one gives. The answer depends on how the testing was done. If the configuration came out of a search, report the shift in the result when only that change is taken out. If the changes were timed individually, give each one's measured ratio and mark it as such. Either figure is that change's contribution.